An IT trainer at a university is deciding which office should pilot Claude Cowork first. One office has thick procedure manuals, and she wonders whether it must still work through every beginner stage before it gets a tool for the whole department.

Anthropic's guide "How teams at Anthropic use Claude Cowork" describes adoption as a ladder of five levels, and it names Anthropic's legal team as the clearest example in the company of skipping rungs. The reason given is that the team's process was already written down in memos and frameworks. With that material on hand, the team went from a request like "here's our policy folder, draft this launch review" to a department plugin in a single afternoon. The Legal plugin was built without coding, by pointing Claude at those memos, risk frameworks and policy documents.